Friday's checklist at a game-localization studio that runs Claude on a cloud platform reads: have an admin accept Anthropic's agreement, then shift qualifying clients over that afternoon.

A step is missing at the start. The agreement is the Platform Zero Data Retention terms, which a company accepts to offer zero data retention (ZDR) to eligible end customers, meaning its own clients. On any cloud platform, the company should contact its Anthropic account team before accepting, because the team might need to set up access first.

The afternoon move has to wait as well. Until the account team confirms that ZDR is on for that platform, the studio shouldn't rely on it or move eligible traffic there. If the platform is Amazon Bedrock, the checklist may need one more line, since an opt-in at AWS might be required after accepting.